User profile endpoints on the Claude API (`/v1/user_profiles`) are a separate API from the Admin API, and their credentials differ. They accept a Developer API key or a token carrying the `workspace:developer` scope. Whichever you use must belong to a person or a service account whose role is developer or higher. An Admin API key, the `sk-ant-admin...` kind used for organization management under `/v1/organizations/*`, is not the credential for these endpoints, which register end customers for request attribution.